**When to use quality guidelines**

Quality guidelines, meaning a list in the prompt of qualities the output should have, work well for almost any prompt written for Claude. They act as the baseline for getting consistent, useful output. A length limit such as "keep under 1,000 words" or a format rule such as "list all portion sizes in grams" is a typical quality guideline.